Memory import in Claude's legacy memory experience, which a small number of Team and Enterprise organizations still use, is a three-step process. First, export your memory from your current AI service by giving it a prompt. Second, open the import flow in Claude. Third, paste the exported text and import it. The feature works on the web and Claude Desktop. It is experimental and in active development, so Claude may not always successfully incorporate the imported memories.